**An error `tool_result` as feedback on an invalid call**

A `tool_result` that states an error and sets `"is_error": true` is how developer code answers an invalid tool call in the Claude API, such as one missing a required parameter. Claude can then try the call again with corrections. For a `get_weather` tool whose schema requires `location`, the reply might be:

```json
{
  "type": "tool_result",
  "tool_use_id": "toolu_01A09q90qw90lq917835lq9",
  "content": "Missing required parameter: location",
  "is_error": true
}
```